To find out who asked Claude Tag for a given task in Slack and what it did, an admin looks in more than one location. The Slack thread is one, the resulting work product is another, and each connected tool keeps its own audit log of actions taken there. Two places that sound right hold no full task history: the Claude organization's audit log records admin changes, and the Activity page under Claude Tag in Organization settings does not log every task with its requester.